Zero Data Retention, when an organization has it enabled, rules out `/web-setup` and the other cloud session features of Claude Code. `/web-setup` is the Claude Code CLI command that connects GitHub for cloud sessions, which run Claude Code on cloud infrastructure rather than on your machine. Customer-managed encryption keys (CMEK) carry a related limit: an organization that uses CMEK can't start Claude Code cloud sessions either.